The OpenTelemetry settings page in the Claude Console (https://platform.claude.com/settings/opentelemetry) is where a disabled destination is brought back. A destination is an OTLP endpoint that receives Claude API spans. Fix the cause first. Then, with the **Workspace** filter showing **All**, click the destination, check the fix with **Send test**, and click **Enable**. The **Delivery** column may keep showing **Failing** with the previous error until the next delivery takes place.